**Q: A colleague says one Zoom app can ask for old-style and new-style scopes at the same time. True?**

Your colleague is correct. The OAuth skill of the partner-built Zoom plugin, found in Anthropic's knowledge-work-plugins repository, says you can request both Classic scopes and the newer Granular scopes in the same app. Its example mixes them in one space-separated value:

```
scope=meeting:read user:write:admin meeting:write:invite_links:admin
```

Here `meeting:read` (view own meetings) and `user:write:admin` (manage account users) are Classic scopes. The four-part `meeting:write:invite_links:admin`, which creates invite links for the account, is a Granular scope.